**Q: Variant B of our Claude API pipeline scores lower than variant A, and the eval gives no clue why. Rows just say pass or fail. Is the case design to blame?**

Probably, if each case bundles several skills. A case that needs retrieval and reasoning and formatting shows 0 as soon as any one of them breaks, so a wrong document, a logic slip and a malformed output all look identical.

Bundled cases are fine when a headline number is all you want. For diagnosing why variants differ, have each case test one capability. For example, one group checks retrieval only, another supplies the document and checks reasoning, and a third checks format. The group where B drops points to the cause.